Making it easier to build "fun little hardware devices that integrate with Claude" is Anthropic's stated reason for providing a Bluetooth Low Energy (BLE) API that is lightweight and opt-in. The company says that the creativity of the maker community around Claude has impressed it. Both statements appear in the README of anthropics/claude-desktop-buddy, one of Anthropic's repositories on GitHub.